**Q: Did Anthropic really claim Claude can get workbooks and slides done in hours instead of weeks?**

It did. In describing its on-demand webinar "How to transform work with Claude for Excel and Claude for PowerPoint," Anthropic says that Claude in Excel and PowerPoint helps users deliver publication-quality workbooks and slides "in hours, not weeks." The same webinar page, which cites improvements such as Claude Opus 4.6 and Cowork alongside the two Office products, also claims that anyone can now move from raw data to polished, publication-ready outputs, with Claude acting as a strong thinking partner. Both statements are Anthropic's own claims about its products.